Helen directs a genomics institute and is drafting a note about a new way to run single cell pipelines by talking to Claude. She is unsure which of her staff should receive it. The 10x Genomics integration, a desktop extension in the Claude Desktop App, is meant for four groups. Computational biologists who analyze single cell genomics data use it to streamline cloud-based analysis workflows. Bioinformaticians who process multiple samples get efficient batch processing. Research scientists who generate single cell data in the lab gain an intuitive interface for running standard pipelines. Core facility managers, who process samples for multiple research groups, use it to manage numerous analyses. Helen addresses her note to all four roles and adds that users need a 10x Cloud Analysis account.